**When the latest plugin version isn't what members run**

An IT team built a release tracker for a plugin that their organization owns and syncs from Git. The tracker calls the Plugins API, takes the newest version it finds, and announces it as live. After one push, the tracker reports a rollout while colleagues still have the previous version.

The cause is a change in how Git-synced updates to organization-owned plugins roll out. An update can now wait for its content scan, and during that wait members keep the version they have. The newest version and the served version, meaning the one members actually get, can therefore differ.

Any Plugins API code that treats the newest version as served needs updating, so the tracker should report the served version. The change reaches organizations gradually, which means that similar code elsewhere can look correct until its organization receives the change.